**I assumed an API key is the standard way to authenticate to the Claude API everywhere, laptop and CI alike. Is that still the advice?**

No, the recommendation depends on where the code runs. For local development, the recommended route is to sign in with `ant`, the Claude API's command-line tool:

```bash
ant auth login
```

An API key remains available as an alternative if you prefer one. The advice changes for code that runs in CI or on a server with an identity provider. In that setting, set up Workload Identity Federation instead. So a typical split is `ant auth login` on your own machine and Workload Identity Federation for the pipeline or server that has an identity provider.